# Questions from a new teammate about Claude Code's April 2026 releases

**Our company uses Google Vertex AI. Is there guided setup?**
Yes. Claude Code 2.1.98 (April 9, 2026) put an interactive Vertex AI wizard behind the "3rd-party platform" choice on the login screen. It led the user through authenticating with GCP, configuring the project and region, verifying credentials and pinning models.

**What effort level became the default for Vertex users?**
High. On April 7, 2026, version 2.1.94 moved the default up from medium. The change applied to API-key users, to Bedrock, Vertex and Foundry users, and to Team and Enterprise users. Use `/effort` to control the level.

**I started a session in another worktree of our repository. Do I have to go there to continue it?**
No. Version 2.1.94 improved `--resume` so that a session from another worktree of the same repository resumed directly. Previously it printed a `cd` command.

**The screen is busy. Is there a condensed display?**
For `NO_FLICKER` mode, version 2.1.97 (April 8, 2026) added a focus view, toggled with `Ctrl+O`. It showed the prompt, then a single-line summary of tool use with edit diffstats, then the final response.

**We keep Cedar policy files in the repository. Are they highlighted?**
Version 2.1.97 added syntax highlighting for both Cedar extensions, `.cedar` and `.cedarpolicy`.

**Does Claude Code include a skill for Managed Agents?**
The `/claude-api` skill was updated to cover Managed Agents alongside the Claude API. Both 2.1.97 and 2.1.98 listed that update.